`dispatch_readonly` and `dispatch` are the two Headless 360 tools that actually call a Salesforce operation, and the `crm-autopilot` skill in Anthropic's small-business plugin divides them strictly. It tells Claude to send any read through `dispatch_readonly` and to use `dispatch` only for the one write the owner approved. `dispatch` runs as the signed-in user and carries that user's access. No delete operation exists.